**Deciding whether to append the refusal's content**

Did server tools run before Claude refused the request? If so, the retry must pick up where the response stopped, with the refusal's assistant content added to the messages. Sending only the original body and the token fails with `fallback_credit_token: this token must be redeemed by continuing the partial response (append the assistant content from the refusal)`. These two options, a plain resend and a continuation, are the retry forms of fallback credit, the beta named `fallback-credit-2026-07-01`.